# Worked example: tracing a short text stream from Claude Opus 5.6

This Anthropic Python SDK program streams a Messages API response from `claude-opus-5-6` and prints each piece of text as it arrives:

```python
client = anthropic.Anthropic()

with client.messages.stream(
    model="claude-opus-5-6",
    messages=[{"role": "user", "content": "Hello"}],
    max_tokens=256,
) as stream:
    for text in stream.text_stream:
        print(text, end="", flush=True)
```

The loop sees only strings. Underneath, the Claude API sends server-sent events (SSE), each with an event name and JSON data. An example response runs as follows.

**Opening.** `message_start` delivers a message with `"content": []`, `"stop_reason": null` and initial usage, here `{"input_tokens": 25, "output_tokens": 1}`. A `content_block_start` event then opens an empty text block at index 0.

**A ping.** The next event in this run carries no text:

```sse
event: ping
data: {"type": "ping"}
```

Pings have no fixed count. Any number can be scattered through a response.

**The text.** Two `content_block_delta` events follow. Each holds a typed `delta` that updates the content block named by `index`:

```sse
event: content_block_delta
data: {"type": "content_block_delta", "index": 0, "delta": {"type": "text_delta", "text": "Hello"}}

event: content_block_delta
data: {"type": "content_block_delta", "index": 0, "delta": {"type": "text_delta", "text": "!"}}
```

Joined in order, the `text_delta` values give `Hello!`, and `content_block_stop` closes block 0.

**The ending.** The stop reason, null at the start, is reported near the end in `message_delta`:

```sse
event: message_delta
data: {"type": "message_delta", "delta": {"stop_reason": "end_turn", "stop_sequence":null}, "usage": {"output_tokens": 15}}

event: message_stop
data: {"type": "message_stop"}
```

Code that needs to know why the response ended therefore reads `message_delta`, since `message_start` has no stop reason to offer yet.